**Q: Commands to install a community plugin in Claude Code?**

The anthropics/claude-plugins-community README gives two commands. The first adds the marketplace to Claude Code, and the second installs a plugin from it:

```bash
claude plugin marketplace add anthropics/claude-plugins-community
claude plugin install <plugin-name>@claude-community
```

Replace `<plugin-name>` with the plugin that you want. The suffix in the install command is `@claude-community`, which is shorter than the repository's name.

Before relying on these commands, know that the repository is deprecated and will be archived and then deleted. The README warns that plugins installed from this marketplace may stop loading, and it asks users to install them again from claude.ai/plugins.